**Getting strict tool use without setting it in Java**

Three pieces of work are done for a developer who describes a tool's inputs as a Java class: producing the JSON schema, parsing Claude's arguments into an object, and turning on strict tool use. The Claude Java SDK handles all three within its tool runner, which is in beta and drives the loop of tool calls and tool results. The schema and the parsing are derived from the class itself, and the tool is marked `strict: true`. The type that triggers this treatment is `BetaRunnableTool`, imported from `com.anthropic.helpers`.

```java
import com.anthropic.helpers.BetaRunnableTool;
```